**What's the EvidenceChain™ Delivery Agent, and who built it?**

It is an ABC Legal agent that took over a weekly chore an account manager used to do by hand. EvidenceChain.com is ABC Legal's proprietary site where courts, plaintiffs and defendants look up the record of a service completed in the field, and one customer wanted specific records pulled from it on an ongoing basis. The agent pulls a database report of matching jobs, retrieves each PDF using a browser built into the Claude Managed Agent, and delivers it to the customer's FTP server daily. The account manager who set it up had never automated anything and built it in about an hour by describing it to Claude Code.